**Q: I read that a time-pressure prompt roughly halves a Claude agent's runtime. Can I plan on that for physics-style problem solving?**

No. The 47% figure comes from DRACO research tasks, where a single Claude Opus 5.5 agent at `medium` effort was told that time matters and shown the elapsed time on every request. Other benchmarks saved much less. The typical task took 14% less time on HLE and 7% less on an internal Anthropic physics set, and the physics score fell 3.0 points.

If you need a larger cut, lowering effort to `low` saved more time and more cost than the two changes did, but it also lost more score. Measure both options on your own problems to see which loss you can accept.